For a quarterly slide, an analyst at a manufacturer adds up monthly active users across each Claude product. The sum is higher than expected, and he finds people counted under chat and again under a newer category.

That category is Chat and Cowork unified, which brings Cowork's features into claude.ai chat. In the Claude Enterprise Analytics API, one user can be in the chat or Cowork counts and in the unified counts together. Some activity, voice mode for example, can still be reported under chat or Cowork. A weekly or monthly window can also hold both kinds of activity on different days, such as days before and after the user started.

On the day a user starts, or the day it is turned off for them, activity can split between products, and the way it splits is not guaranteed. For a headcount, he should use the overall active user count instead of a sum.